**Claude Code crashes or hangs at startup but reports a version**

Start with what `claude --version` does. If the shell answers command not found, repair your PATH before anything else, because the binary checks depend on it. If a version appears yet Claude Code crashes or hangs when launched, narrow down the cause by verifying that the binary is present and executable, then that it runs.

```bash
ls -la "$(command -v claude)"
claude --version
```

That pair works on macOS and Linux. Windows PowerShell users replace the first line with `Get-Command claude | Select-Object Source`.